Up to twenty agents come back per page by default when a client lists Claude Managed Agents on Amazon Bedrock through the beta `GET /anthropic/v1/agents` endpoint. A client can choose a different page size, as long as it does not exceed 100 results. The setting that controls this ceiling is the optional `limit` query parameter, shown here capping a page at 50 agents:

```
GET /anthropic/v1/agents?limit=50
```